Getting a first status page published for a project takes a request and a pointer to the project's sources, such as a design doc, a tracker, or the repo along with its pull requests. The request can be a plain ask for a status page or the slash command `/project-artifact`. Building the page, publishing it and reporting its URL are then handled by project-artifact, a plugin in Anthropic's `claude-plugins-official` repository.